A contractor joins a crop-monitoring company to prototype a field-report agent. The brief says that the agent service should run on the company's own servers, and she wonders where to sign up.

What she wants is self-hosted Claude Managed Agents, a server that the company operates and that uses the same routes, event stream, and error format as the hosted service. How she gets in depends on whether the company's organization has access yet.

If it doesn't, someone at the company requests access by contacting its Anthropic account team. If the company's Claude Console organization already has access and she belongs to that organization, she signs in to the Claude Console at https://platform.claude.com and switches to that organization. Switching is the step to remember when she is a member of several organizations, such as her own and her client's.